After years of running a veterinary clinic's appointment reminders from a small Sinatra app, a developer wants to add an AI worker that drafts follow-up notes. Her first attempt builds HTTP requests by hand, and she wonders whether Ruby has a proper library for the job.

It does. The Ruby SDK for Claude Managed Agents is the gem named `anthropic`. One shell command installs it:

```bash
gem install anthropic
```

The same name loads the library in code, after which a client can be constructed:

```ruby
require "anthropic"

client = Anthropic::Client.new
```

Managed Agents calls sit under the client's `beta` namespace, for example `client.beta.agents.create`, `client.beta.environments.create` and `client.beta.sessions.create`. She should use the Ruby SDK's own method and field names, and should not guess them from cURL request shapes or from an SDK for another language.